Before approving a trial, a data services lead at a healthcare company wants to hear from a paying customer about whether AI-built pipelines hold up. Anthropic's Matillion case study quotes Ammad Baig, Director of Enterprise Data & AI Services at Precision Medicine Group, on Maia, Matillion's Claude-powered assistant. "Maia handles everything from legacy ETL migrations to building production-ready pipelines at machine speed, with logic quality we can trust," he said. He added: "It’s fundamentally accelerating our workflow while reducing manual overhead." His comment covers two kinds of work, moving old ETL processes and building new pipelines, and addresses both speed and trust in the logic. It is one customer's assessment of his own team's experience.